The description "least likely to change the answers" marks the upper limit of what can be claimed for an unchecked latency change on the Claude API. It travels with a second statement: what would check it. That check is the project's eval, the test that shows whether quality held on this particular workload. The phrase stands in for words such as "free" or "safe". It is needed even when the change "adds no cost", since that label speaks about dollars only and a change that leaves the bill flat can still alter the model's answers.